**Structured JSON through a tool definition**

The Claude Cookbook recipe "Extracting structured JSON using Claude and tool use", published April 3, 2024, shows a way to get well-structured JSON from Claude with the Anthropic Python SDK. The developer defines a custom tool whose `input_schema` describes the JSON shape they want, and Claude fills in that shape when it calls the tool. The recipe applies the idea to tasks such as summarization, entity extraction and sentiment analysis.

A tool in this recipe is a Python dictionary placed in a list called `tools`. It has three keys. The `name` identifies the tool, the `description` says what it does, and the `input_schema` describes its arguments. That schema has `"type": "object"`, a `properties` map in which each field gets a `type` and usually a `description`, and a `required` list of field names.

No Python function implements the tool, and nothing is executed when Claude calls it. The arguments of the tool call are themselves the result. The program finds them by looping over `response.content`, the content blocks of the message that Claude returned, and picking the block whose `type` is `"tool_use"` and whose `name` matches the tool. For the recipe's `print_summary` tool, the loop is:

```python
json_summary = None
for content in response.content:
    if content.type == "tool_use" and content.name == "print_summary":
        json_summary = content.input
        break
```

After the loop, `json_summary` holds `content.input`, the data that Claude produced for the schema.

Tool use is not the only route to JSON. For developers who want structured JSON from Claude without defining any tools, the recipe points to a separate cookbook titled "How to enable JSON mode".